**Reading the change history of a memory store**

To see how the memories in a memory store changed over time, a developer using the Claude API takes the store's `memstore_...` ID, places it after `/v1/memory_stores/`, appends `/memory_versions` and sends a GET request to the host `api.anthropic.com`. For a store with the ID `memstore_01Wf3kQ8tZxB2mVr7HcJ4aNd`, the request looks like the line below. This beta operation is called List Memory Versions.

```
GET https://api.anthropic.com/v1/memory_stores/memstore_01Wf3kQ8tZxB2mVr7HcJ4aNd/memory_versions
```